**Collecting past runs to pick demo material**

Ahead of a trade show, a developer at a paint-color matching app wants to pull complete transcripts of the agent's earlier runs and choose the best ones. Nothing should be modified along the way.

On Claude Models on Google Cloud (Anthropic managed), `roles/claude.viewer` suits this job because it holds the IAM permission `sessions.get`. That single permission authorizes nine GET routes for a session, which is one agent run:

```
GET /v1/sessions/{session_id}
GET /v1/sessions/{session_id}/events
GET /v1/sessions/{session_id}/events/stream
GET /v1/sessions/{session_id}/resources
GET /v1/sessions/{session_id}/resources/{resource_id}
GET /v1/sessions/{session_id}/threads
GET /v1/sessions/{session_id}/threads/{thread_id}
GET /v1/sessions/{session_id}/threads/{thread_id}/events
GET /v1/sessions/{session_id}/threads/{thread_id}/stream
```

The export script finds sessions with `GET /v1/sessions`, which uses `sessions.list`, another Viewer permission, and then reads each session's `/events`. The reach is wide: anyone granted the Viewer role can read the full event history of every session.